"My follow-up message must be getting lost," wrote a developer at a grocery-delivery service. Her agent reported the staging deploy before any release note appeared, although her code asked for the note as soon as the deploy began.

She was running the Python tutorial program for async tools in Claude Managed Agents (beta, header `managed-agents-2026-04-01`), where a client messages the agent, here on `claude-opus-5-6`, while a custom tool runs. Sending the request during the deploy doesn't promise that the draft lands first. The tutorial's stand-in for deployment code is very quick:

```python
def run_deploy(tool_input: dict[str, object]) -> str:
    time.sleep(2)
```

After just 2 seconds the stand-in can be finished, before the agent has written the draft. That order is a possible outcome of a working program. To give the draft time to arrive first, she can lengthen the sleep to 60 seconds and rerun with a new session.